A Console Admin API key receives a 403 from Compliance API endpoints such as those for users, groups, roles, chats, files, and projects, because it cannot carry their scopes. That is one of two outcomes for a linked Claude Console organization with Enterprise Frontier Safeguards while its Claude Enterprise parent has the Compliance API off. In the other, the key does hold the right scopes, and the response is the 400 error "Compliance API not enabled".